`@beta_tool` in Python and `betaTool()` in TypeScript both accept raw JSON Schema, so the Claude API tool runner (beta) works without Pydantic or Zod. A schema like this one is the format in question:

```json
{
  "type": "object",
  "properties": {
    "location": { "type": "string", "description": "City and state, e.g., San Francisco, CA" }
  },
  "required": ["location"]
}
```

The remaining SDKs with a runner define tools with plain structs, maps or classes. Avoiding a validation library is therefore no reason to drop to a manual loop.